**Zoom Meeting SDK, Windows: how to tell a private chat from a message to everyone?**

Check the message's `SDKChatMessageType`, which `GetChatMessageType()` returns. The Windows chat example in the Zoom plugin for Claude (anthropics/knowledge-work-plugins) handles three values for incoming messages. `SDKChatMessageType_To_All` means the message went to everyone, `SDKChatMessageType_To_Individual` marks a private message, and `SDKChatMessageType_To_WaitingRoomUsers` marks one sent to the waiting room. With `chatMsg` as the incoming `IChatMsgInfo*`, the example's logic is:

```cpp
SDKChatMessageType msgType = chatMsg->GetChatMessageType();
switch (msgType) {
    case SDKChatMessageType_To_All:
        std::cout << "  (sent to everyone)" << std::endl;
        break;
    case SDKChatMessageType_To_Individual:
        std::cout << "  (private message)" << std::endl;
        break;
    case SDKChatMessageType_To_WaitingRoomUsers:
        std::cout << "  (to waiting room)" << std::endl;
        break;
}
```